After a configuration rollout, a desktop engineer at a game studio gets a puzzling ticket. She enabled the classifier-reviewed mode for everyone, yet one programmer's Code sessions in Claude Desktop on 3P don't have it.

The mode is Auto mode, where a safety classifier reviews Claude's actions and blocks those it judges risky. The engineer set `autoModeEnabled` to `true`, but that key is not the only control. In Code sessions, a separately deployed Claude Code managed-settings file that sets `disableAutoMode` to `"disable"` also turns Auto mode off, whatever `autoModeEnabled` is set to.

She should check whether the programmer's device has a Claude Code managed-settings file with that value. As long as `disableAutoMode` is `"disable"` there, no value of `autoModeEnabled` brings the mode back to Code sessions. Auto mode also needs a model that supports it.